`/model`, `/effort`, and `/fast` each accept a value directly after the command in the dispatch input of Claude Code's agent view (opened with `claude agents`, research preview), where they set what newly dispatched background sessions start with. Typed alone, each opens a list to pick from. The value `default` undoes a choice. `/effort`, `/fast`, and a bare `/model` require Claude Code v2.1.299 or later.

```text
/model opus
/effort default
```